While prototyping an agent that drafts property listings for a real estate site, a Java developer types `client.` and scrolls through autocomplete, looking for anything about agents or sessions directly on the client. She starts to suspect that she installed the wrong library.

She is looking one level too high. In the Anthropic Java SDK, Claude Managed Agents is reached through the beta namespace, so each call passes through `client.beta()` first. Three resources hang off it:

```java
client.beta().agents()
client.beta().environments()
client.beta().sessions()
```

`client.beta().agents()` handles agents, the persistent objects that carry the model, system prompt and tools. `client.beta().environments()` handles environments, where a cloud configuration with its networking options is defined. `client.beta().sessions()` handles sessions, which reference an existing agent. Each resource has a `create` call, and the model classes follow the same layout, as in `com.anthropic.models.beta.environments.EnvironmentCreateParams`.